A graduate student finds a mistake in a Claude Cookbooks example, reports it on GitHub, and wonders whether he will be asked to fix it himself.

That depends on the bug. The review-issue command in anthropics/claude-cookbooks (`.claude/commands/review-issue.md`) tells Claude to acknowledge a bug report, thank the reporter and verify the issue if possible by checking the referenced file or code. The drafted reply then takes one of three forms. A valid, simple bug brings an invitation to submit a pull request (PR) with signed commits. A valid but complex bug is acknowledged, with a note that it's on the project's radar. A bug that is already fixed gets a reference to the fixing PR or commit. The command's example begins: "Thanks for the report! Would you be open to submitting a PR to fix this?"